# Questions and answers: models and model metadata in the Anthropic Python SDK

**Which release added each 5.5 model name?**
The Anthropic Python SDK added `claude-opus-5-5` in version 1.8.0 on 2026-09-22, `claude-sonnet-5-5` in version 1.9.0 on 2026-09-28, and `claude-haiku-5-5` in version 1.12.0 on 2026-10-07.

**Did tool features ship with those models?**
Yes. The 1.8.0 entry for `claude-opus-5-5` also covered inline tool definitions and MCP tool-list pinning, and it carried a beta label. Typed computer and browser toolset tool calls shared the 1.12.0 entry with `claude-haiku-5-5`. Version 1.9.0 added the option of running tool calls while the reply streams.

**When could an app filter models by lifecycle stage?**
Version 1.12.0 added lifecycle stage fields and a lifecycle stage filter to `/v1/models`. Model objects gained `line` in that release as well.

**What did model capabilities gain in 1.12.0?**
They gained `disabled` among the thinking types, plus web search and code execution support.

**Is `between_tools` from the same release as `disabled`?**
No. The `between_tools` thinking type was added earlier, in 1.9.0.

**Where do cache diagnostics appear?**
They appear as `diagnostics` on `Message` and on `MessageCreateParams`. Version 1.9.0 made cache diagnostics generally available (GA).

**Did 1.12.0 deprecate anything?**
It deprecated `name` on role-based access control (RBAC) roles and added `display_name` to them. Another administrative addition in 1.12.0 was the `include_default` parameter for listing workspaces.